"Paste a link or a doc, or give me the short version" is a prompt meant to spare users from retyping what they have already written. It is the default request whenever an answer would run longer than a sentence. The working assumption is that items such as a playbook, handbook, style guide, escalation matrix, company description, jurisdiction list or matter portfolio are written down somewhere, so a link or paste is requested ahead of typing from memory. Claude is given this instruction by the cold-start-interview skill of the privacy-legal plugin in the anthropics/claude-for-legal repository.